The clinical trial protocol template in the clinical-trial-protocol skill of Anthropic's anthropics/healthcare repository contains two types of text. Instruction/explanatory text is indicated by *italics*. Example text is indicated in [regular font], and within example text, <angle brackets> mark the places where specific information needs to be inserted.